Should a ticket-routing service run on Claude Haiku 5.5, built for high-volume, latency-sensitive tasks, or on Claude Sonnet 5.6, described as the best combination of speed and intelligence? Answering means first establishing the criteria that matter for the use case and then picking the model that fits them. Anthropic covers that process in its Choosing a model guide, located at platform.claude.com/docs/en/about-claude/models/choosing-a-model.